**plan-payroll: ledger, payment and mail connector failures**

The plan-payroll skill in Anthropic's Small Business plugin treats failed connectors differently depending on their role. If the owner's ledger cannot be reached, whether that is MYOB, NetSuite, QuickBooks, Xero or Zoho Books, Claude is instructed to stop and report the problem by category, because the cash forecast is the foundation of the chain. A failure in a payment connector or in the mail connector (Gmail or M365) does not end the run. In that case Claude names the failed connector and carries on with the remaining work.